**Q: I thought plugin evals ran in a totally clean config. So why do I get different results on my company laptop than on my personal machine?**

The clean configuration has an exception: managed settings. `claude plugin eval` gives each run a temporary Claude Code configuration without your personal or project files, but restrictions in managed settings, which an administrator deploys to the machine, still apply inside the run. If your company laptop has such a policy and your personal machine doesn't, the same plugin and suite can produce different results because of that policy. When you compare scores from two machines, check whether one of them is managed and what its policy restricts.